**What `sandbox.failIfUnavailable` does**

`sandbox.failIfUnavailable` set to `true` makes Claude Code exit when Bash sandboxing fails its startup check, such as with a missing package. If sandboxing fails later in the session, Claude Code refuses sandboxed commands, although excluded commands and commands a developer types after `!` can still run. Removing the key makes Claude Code run Bash commands unsandboxed when the startup check fails.

```json
{
  "sandbox": {
    "enabled": true,
    "failIfUnavailable": true
  }
}
```